**Q: We have some jobs on Azure Functions and others on AKS, all calling the Claude API. I assume these are two unrelated federation setups?**

They are closely related. For Workload Identity Federation (exchanging a Microsoft Entra ID token for an Anthropic access token), the platform determines the identity mechanism. VMs, VM Scale Sets, App Service, Functions, and Container Apps use a managed identity. Azure Kubernetes Service (AKS) uses Entra Workload Identity.

The token that reaches Anthropic has the same key contents on both paths: your tenant-specific Entra issuer, plus the managed identity's object ID in the `sub` and `oid` claims. Your Functions jobs and your AKS jobs differ only in how they obtain that token.